**My latest prompt tweak pushed the train score way up. Should I mark it as the new best in my `/claude-api hillclimb` state file?**

Only if the test score went up too. In the Claude eval hill-climbing loop (run the eval, read the failures, make a change, run again), `_state.json` is updated after every scored round, and the round number advances each time. The `best` field moves only when that round's test score beats the current best. Train cases are the ones you read while iterating, so a jump there is part of the process and does not decide the winner. Suppose `best` holds a test score of 0.70 and your round lands at test 0.68 with a higher train score. You record the new round number and leave `best` where it is.